Four setups raise the odds of `schema_compilation_rate_limit_exceeded`, the error for exhausting an organization's share of JSON output schema compilation time on Claude Opus 5.6 and Claude Sonnet 5.6. They are Amazon Bedrock, Vertex AI, HIPAA readiness, and a customer-managed encryption key. In any of them the limit is more likely to be reached even when only one schema is in use, so the advice is to send requests more slowly. Bedrock and Vertex AI return 529 for it, where the Claude API returns 429.